**Q: Zoom Contact Center: scheduled callback takes an `entryId`, same as chat, right?**

No. According to the Contact Center runbook in the partner-built Zoom plugin from Anthropic's knowledge-work-plugins repository, scheduled callback uses an `apiKey`. The two credentials are split by scenario:

- `entryId` is required for the chat, video and ZVA channels.
- `apiKey` is required for scheduled callback and for campaign/web-tag scenarios.

One more credential check applies if you are building a Contact Center app that runs in the Zoom client. In that case the runbook tells you to validate the app credentials and the OAuth setup in Marketplace.